**Q: My decider sometimes takes six or seven seconds to think. I figured srt-proxy just holds the request and forwards it once the allow shows up. Am I wrong?**

You are. srt-proxy, the standalone HTTP proxy of Anthropic's Sandbox Runtime, runs the only timer, and it waits 5 seconds for each verdict from the decider (the separate process that allows or denies requests). After that it answers the client 503 with `X-Deny-Reason: decider_unavailable`. A verdict that arrives late for that request id is dropped without effect, so an allow at six seconds forwards nothing.

The proxy also forgets old ids. Those more than 4096 below the newest are forgotten, and late messages for them are dropped.